**The record button that never appears on iPhone**

Ben's pronunciation-practice app shows its record button only when a capability check passes. Learners using Claude on iPhones never see the button, though he requested the microphone in `_meta.ui.permissions`.

The app is an MCP App, an interactive interface inside Claude's conversation, and the check is the problem. Ben reads `app.getHostCapabilities()?.sandbox?.permissions`, but Claude on mobile doesn't report the camera or the microphone in that field.

He should call the browser API, such as `getUserMedia()`, without checking the field, and handle a refusal. Refusals are a normal case. On Android, MCP Apps have no camera or microphone access. On iOS, the user has to allow it first, and a view that Claude allows to embed a site can't use either feature.